An advertiser who wants Claude to work with their own Google Ads, Meta, LinkedIn, TikTok or Microsoft Advertising accounts, or accounts on other ad platforms, can find a plugin for this in the Claude marketplace. The same plugin reaches four further services: GA4, Tag Manager, Search Console and Merchant Center. Its name is PaidSync, and the developer listed as its maker is also called PaidSync.